**Q: My `PreToolUse` and `PostToolUse` hook input types in the Python Claude Agent SDK have no tool call ID, and I can't see which subagent stopped either. Am I on an old version?**

Probably one earlier than 0.1.29. That release of the Python Claude Agent SDK added missing fields to several existing hook types.

On the input side, `PreToolUseHookInput` and `PostToolUseHookInput` both gained `tool_use_id`. `SubagentStopHookInput` gained three fields: `agent_id`, `agent_transcript_path` and `agent_type`.

Two output types changed as well. `PreToolUseHookSpecificOutput` gained `additionalContext`, and `PostToolUseHookSpecificOutput` gained `updatedMCPToolOutput`. After upgrading to 0.1.29 or later, the tool call identifier and the subagent details you're looking for are part of the hook types.